The AI Fluency for pK-12 Train the Trainer kit on Claude Academy is intended for use in the trainer's own building. The trainer takes the deck, the facilitator guide, and the learner workbook back there, adapts them to their room, and leads colleagues through the 4D Framework. The delivery is meant to be in the trainer's own voice.